**Claude still reads the old section or tool description**

A Claude Code mod may return new text for a system prompt section, or for the description of a tool loaded upfront, while Claude goes on reading the wording saved with the conversation until a compaction or a new conversation. From Claude Code v2.1.299 until v2.1.321, the change arrived on the next turn. Since v2.1.321, the saved wording stays in place when the `prompt.section` or `tool.describe` hook's return value lacks `breakPromptCache: true`.

```js
return { text, breakPromptCache: true }
```